**Can I hand a `Path` straight to a Claude Managed Agents session in Java, or is there a step in between?**

There is a step in between. The session refers to a file by ID, so you upload first and attach second. With the Anthropic Java SDK's beta files API, the upload takes a `java.nio.file.Path`:

```java
var dataCsv = Path.of("data.csv");

var file = client.beta().files().upload(FileUploadParams.builder()
    .file(dataCsv)
    .build());

var fileResource = BetaManagedAgentsFileResourceParams.builder()
    .fileId(file.id())
    .mountPath("/data.csv")
    .build();
```

The returned `file.id()` is the link between the two steps. It goes into a `BetaManagedAgentsFileResourceParams`, which describes the file as a resource, meaning something attached to the session. Pass that object to `.addResource(...)` on the `SessionCreateParams` builder, and the session has the file.